Halfway through planning next week's routes, a food-truck owner finds the street-closure notice and drops it into the app. The Claude agent is mid-job, and the developer wants the notice handed over without starting again.

Claude Managed Agents can attach an uploaded file to a session (a running job of an agent) that is already open. In the Anthropic Java SDK, the file resource goes inside a wrapper: set a `BetaManagedAgentsFileResourceParams` on `ResourceAddParams.builder()` through `.betaManagedAgentsFileResourceParams(...)`, and pass the result with the session ID to `client.beta().sessions().resources().add(...)`.

```java
var resource = client.beta().sessions().resources().add(session.id(), ResourceAddParams.builder()
    .betaManagedAgentsFileResourceParams(BetaManagedAgentsFileResourceParams.builder()
        .fileId(file.id())
        .build())
    .build());
System.out.println(resource.id()); // "sesrsc_01ABC..."
```

The `file` variable holds the result of `client.beta().files().upload(...)` for the notice. The call returns a resource with its own ID, shaped like `"sesrsc_01ABC..."`, which is the value needed if the notice is detached later.